One shared `system`, one shared `tools` list and a single deletion of all earlier thinking: that is the fallback for a multi-model Claude conversation that has per-model prompts or tools and does not use `adaptive` thinking. Such a conversation fails the preserved-thinking prefix check where one model verifies the history behind another model's blocks. The alternative, which lets each model keep its own last version, is closed to it, because `adaptive` thinking is a requirement of `prefix_mismatch_behavior` set to `"drop_block"`.